Priya designs interfaces at a small agency and wants to fix the spacing in her team's front-end repository herself. She has a paid Claude plan, but every setup guide a colleague sends her starts with pasting commands into a terminal, and she would rather avoid that.

The recommended way to start with Claude Code needs no terminal at all. Priya downloads Claude Desktop, signs in with her paid plan, and opens the "Code" tab. Claude Code is included in Claude Desktop, so she has no second program to install. There is no separate login either, because Claude Code uses the account she is already signed in with in Claude Desktop. From the "Code" tab she starts a new session, chooses the folder that holds the repository, and can begin asking Claude about the layout code.